**Reviewing our config, I see `claude-mythos-5-1` for the Claude API and `anthropic.claude-mythos-5-1` for Bedrock. Before I touch either string, what should I read to understand how Claude model names and versions work?**

Read "Model IDs and versioning" in the Claude Platform documentation: https://platform.claude.com/docs/en/about-claude/models/model-ids-and-versions. That page explains three concepts and how each works: model IDs, aliases and pinned snapshots.

Both of your strings are valid model IDs for Claude Mythos 5.1, whose ID depends on the platform. The Claude API, Microsoft Foundry and Claude Models on Google Cloud (both Google managed and Anthropic managed) use `claude-mythos-5-1`. Amazon Bedrock uses `anthropic.claude-mythos-5-1`, and Amazon Bedrock (bedrock-runtime) uses `global.anthropic.claude-mythos-5-1`. On every platform, this model requires verification through one of Anthropic's verification programs.